**My Claude recap says 40% of my month was recipes, which can't be right. I assumed these numbers were exact counts. Is something broken?**

An off figure can happen without anything being broken. Claude generates the monthly recap's summary and topic breakdown from your chats and from your sessions and tasks in the cloud. Because those parts are generated, the proportions or the narrative summary can occasionally be inaccurate. If a percentage or description looks wrong, report it with the thumbs feedback, the two thumbs for rating the recap at the bottom of the Reflect page in Settings.